Amara maintains the scripts at a nonprofit that keep its Claude Desktop settings in sync. When the server says she is sending too much, her script waits a fixed five seconds, a number she picked by guessing, and sometimes fails again.

No guess is needed. When the Admin API endpoint for the Enterprise Admin Console configuration returns `429`, the response carries a `retry-after` header with the number of seconds to wait before retrying. The status appears because Admin API requests share a per-organization limit of 100 requests per minute.

She has curl save the response headers so that her script can read the value:

```bash
curl -sS --fail-with-body -D headers.txt https://api.anthropic.com/v1/organizations/desktop_config \
  -H "x-api-key: $ANTHROPIC_ADMIN_KEY" \
  -H "anthropic-version: 2023-06-01"
```

On a `429`, the script takes `retry-after` from `headers.txt`, sleeps that many seconds, and retries. `--fail-with-body` needs curl 7.76 or later.